**Checking a background command before rerunning it**

A command running in the background can be the cause of a crash in Claude Code. Starting January 5, 2027, Claude checks for that possibility first and does not go straight to running the same background command again. The check applies when resuming after a crash and shipped in Claude Code version 2.1.359.